Audible's connector listing in the Claude marketplace carries a note for people located outside the United States. According to that note, results may redirect such users to their local marketplace. The same note adds that audiobook availability varies by region. The connector itself provides audiobook recommendations and previews from Audible when it has been added to Claude.